**New evidence after a Safety Case is closed**

*Q: An analyst turned up more context a week after our Safety Case closed. If I overwrite the response file with updated verdicts, will Anthropic take another look?*

No. In Enterprise Frontier Safeguards (beta), a close is permanent: a Safety Case whose `status.type` is `closed` doesn't reopen. Anthropic ignores any response file written to `review-responses/` in your Case bucket after that point, so updated `verdicts` (the optional per-message judgments) would have no effect. The same finality applies to the response itself. Anthropic counts the first valid response that it reads, and you can't change it afterward. Replacing the file works only before Anthropic has read a valid response, so settle your `determination` and verdicts before you write the file.